An administrator who enables Anthropic's Compliance API for the first time today will not find last month's chat or file activities in the organization's activity history. Recording begins at first enablement, and what gets recorded stays for 6 years. A few older entries may still appear in an organization enrolled in Access Transparency, since its events are captured with the Compliance API switched off too. These are the no-backfill and retention rules of the Activity Feed.